Identifying which GrowthBook feature flags are candidates for cleanup starts with looking over the flag inventory. One Claude marketplace plugin surfaces such candidates using staleness criteria and supports searching, filtering and auditing the inventory, according to its listing. Existing flags are found and audited with this command:

```
/growthbook:flag-search
```

These abilities make up the discovery skills of GrowthBook Skills.